`CMA_LIMITS__MAX_LIVE_SUBAGENT_THREADS` is the variable name for `limits.max_live_subagent_threads`, which bounds the subagent threads held at once by one session on a self-hosted Claude Managed Agents server. The default is `25`, and valid values run from `1` to `4000`. A thread keeps counting until it is archived or terminated, whether or not it is doing any work. When the count reaches the limit, the agent can't start another subagent.